**Can I rename the advisor tool to match our naming scheme, like `consult_senior_model`? And is the date in the type optional?**

Neither string is yours to change. The advisor tool in the Messages API, which lets a faster executor model ask a higher-intelligence advisor model for guidance, has two required identifiers that each allow one value. `type` must be `"advisor_20260301"`, date suffix included, and `name` must be `"advisor"`. An entry in `tools` looks like this:

```json
{
  "type": "advisor_20260301",
  "name": "advisor",
  "model": "claude-opus-5-6"
}
```

The `model` field, also required, is where you make a choice. Because the tool is in beta, requests need the beta header `advisor-tool-2026-03-01` as well, which is a separate string from the tool's `type`.